Teams that run Claude Sonnet 4.6 traffic on Priority Tier lose that option when they switch to Claude Sonnet 5, because the newer model doesn't offer it. In terms of tool and platform feature support, this is the only gap between the two models: every other tool and platform feature that Claude Sonnet 4.6 supports is also supported by `claude-sonnet-5`.